`ANTHROPIC_API_KEY` is the environment variable that authenticates `ant`, Anthropic's command-line tool for the Claude API, with an API key. Setting it is the simplest way to get the CLI working. Once the variable holds a key, `ant` commands run from that environment authenticate with it, and no browser login or stored profile is involved.

```sh
export ANTHROPIC_API_KEY="your-api-key"
ant models list
```